After deliveries to a Claude API telemetry destination are restarted, its `delivery_health` values (such as `delivery_health.traces.last_error`) aren't cleared by the restart, because resuming doesn't reset that field. Spans produced during the disabled period aren't sent later either. Resuming OpenTelemetry deliveries is done through `POST /v1/organizations/telemetry_destinations/{destination_id}` with a `state` object whose `type` is `"enabled"`.

```json
{"state": {"type": "enabled"}}
```